Accepting the terms at platform.claude.com/settings/programs, the Programs page in the Claude Console, gives an eligible enterprise organization on Claude Platform two things. If the goal is supplying its own storage and performing its own review, the tool is Enterprise Frontier Safeguards (EFS). If the goal is staying on Anthropic-managed storage while disabling Anthropic Human Review, in which Anthropic's reviewers examine what automated safety monitoring finds, the tool is Enterprise Data Controls, a beta feature.